Hand-built compaction is a way to shrink a Claude agent's conversation history with the developer's own code. It has three steps. First, the code renders the conversation to a plain-text transcript. Second, it asks the model to summarize that transcript. Third, it discards the old messages and substitutes a fresh message list holding only the summary, and the agent continues from that list. The Claude Cookbook's Python sample of this pattern (published March 20, 2026) runs to about 25 lines and has this signature:

```python
def demo_compact(client, messages: list[dict], model: str) -> list[dict]:
    """Summarize the conversation and return a fresh message list containing only the summary."""
```

The summary keeps key decisions and facts but may drop specific numbers or exact phrasing.